Prompt B beats prompt A by several points in the eval for a sports-statistics chatbot on the Claude API. Reading A's failed rows, the developer finds "1,204 yards" marked wrong because the expected value was `1204`. B tends to print bare numbers, while A writes sentences.

When a grader often marks correct outputs wrong, the eval partly measures which variant matches the grader's blind spots instead of which variant is better. B's lead may reflect its formatting habits more than its accuracy.

The way to detect this is to spot-check a handful of the outputs marked wrong. If more than roughly one in ten look like grader errors, fix the grader before any full pass. For an exact or substring match like this one, normalise both sides or accept a small set of equivalent forms, covering thousands separators, units and a sentence wrapped around the answer.